Two different printouts are needed at a badminton club this weekend. For Saturday morning, the volunteer at the front desk wants a blank chart and a pen, so that winners can be written in as matches finish. For Sunday, he wants a version that tells players when and where they play and shows what has already been decided.

The Tournament Bracket Maker plugin for Claude covers both cases. According to its listing in the Claude marketplace, a bracket can be "Empty to fill in by hand, or with byes, times, courts and the results so far." The empty version suits Saturday. The detailed version suits Sunday: it can carry match times, courts, the results up to that point, and byes, meaning rounds in which an entrant advances without playing. In either case the volunteer gives Claude the players and gets a bracket to print.